Task 4 (Chart Generation) of the initiating-coverage skill in `anthropics/financial-services` has a troubleshooting guide that covers label and color problems. Overlapping axis labels are fixed by rotating them, for example with `rotation=45`, or by reducing the font size. Colors that don't look professional are fixed by using an established palette such as Tableau10 or by defining custom corporate colors.

```python
rotation=45
```